**Q: What's the exact shape for a citable document with my own chunks? Python SDK.**

In the Claude API citations feature this is called a custom content document. It is a document block whose `source` type is `"content"`:

```python
title = "Order Tracking Information"
body = "Once your order ships, you'll receive an email with a tracking number."

document = {
    "type": "document",
    "source": {"type": "content", "content": [{"type": "text", "text": body}]},
    "title": title,
    "citations": {"enabled": True},
}
```

The word `content` appears twice inside `source`: once as the value of `type`, and once as the key holding the list of text blocks that form your chunks. `title` and `citations` sit at the top level of the block, beside `source`. Put the block in the content of a user message passed to `client.messages.create`.